The skills and code execution switches in Claude's Organization settings both need to be turned on before an organization owner on a Team or Enterprise plan uploads the `clinical-trial-protocol-skill` ZIP file. To check them, the owner opens Organization settings, searches for "Skills" and clicks the first result. That ZIP file contains the Clinical Trial Protocol Draft Generation sample skill, which drafts phase 2 or phase 3 trial protocols.